**Orientation for AWS engineers: which side handles what on Claude Platform on AWS**

Claude Platform on AWS splits duties between two companies. Anthropic operates the platform, while AWS provides authentication, IAM access control, and Marketplace billing. Knowing the split tells you where to go for each task.

**Throughput belongs to Anthropic.** Rate limits are not handled through AWS quota systems. Anthropic sets them through usage tiers, which are fixed steps. Each step joins a set of rate limits to a monthly spend cap, and a higher step brings more of both. Ramp limits apply as well, bounding the pace at which your organization's token usage on a model can climb.

**Invoices belong to AWS.** Charges arrive on your AWS bill through AWS Marketplace, expressed in Claude Consumption Units (CCUs). They are metered by the hour and invoiced monthly in arrears. Since a CCU isn't a prepaid credit, you hold no balance and make no commitment.

**Your own spend limits live in the Claude Console.** With the Admin role, visit `platform.claude.com/spending/spend-limits` and choose monthly amounts beneath the tier cap, in US dollars at list prices. After adding an email recipient, which every limit requires, find **Monthly spend limit** and click **Set limit** or **Adjust limit**. The control appears under **Organization limit**, and under **Workspace limits** once you select a workspace in the dropdown menu.

**Choice of organization comes from your AWS identity.** The Claude Console doesn't support switching organizations for Claude Platform on AWS. Reaching a different one means signing out and going back through the AWS Console under the IAM role for that organization's AWS account.